What should change in the request when a bakery's wholesale-ordering bot hands a chat from one Claude model to another? The developer has drafted a cleanup step that trims the history and resets options for the new model.

The cleanup step should go. On the Claude API, a mid-conversation model switch resends the same `messages`, with every `thinking` block intact. The beta header and the `block_binding` field, both already sent for preserved thinking, stay in place across the switch. The `model` field is not part of the conversation record in a block's signature, so changing it is not an edit, and the API itself leaves out blocks that the new model cannot read.

One difference in `messages` is allowed. A model that doesn't accept mid-conversation `role: "system"` messages, such as Claude Sonnet 5, gets requests with those messages left out, while the stored history keeps them.